The claude-cookbooks summarization evaluation, built on Promptfoo, is run in three steps. First, set the `ANTHROPIC_API_KEY` environment variable, or other keys required by the providers selected. Second, `cd` into the `evaluation` directory. Third, run the eval command, which reads `promptfooconfig.yaml` and writes to `../data/results.csv`. The view command shows the results afterwards.

```
export ANTHROPIC_API_KEY=YOUR_API_KEY
cd evaluation
npx promptfoo@latest eval -c promptfooconfig.yaml --output ../data/results.csv
npx promptfoo@latest view
```